One stored value links the two halves of a Claude Managed Agents application: the agent's ID. Every invocation reads it and hands it to a new session, the stateful interaction in which the agent does its work, through `sessions.create(agent={type:..., id: ID})`. The ID can be kept in a config file, an environment variable or a database row. It got there during a setup step that ran a single time, when `agents.create()` made the agent and the application saved the `agent_id`.